**What gets dropped when I `/cd` to another project in Claude Code? I'm worried about my MCP servers and a folder I added earlier.**

Expect the old project's servers to go. Claude Code disconnects the project and local-scope MCP servers belonging to the directory you left, plus the servers of any plugin that's no longer enabled after the move.

Your folder's fate depends on how it got there. The previous directory's own additional directories are swapped out for those of the new directory. Anything you added for this session yourself, through the `--add-dir` flag or the `/add-dir` command, is kept. So if you added that folder with `/add-dir`, it stays available after the move.